**Q: Our backend is GraphQL. Has Anthropic shown what a category for that would look like in the Claude Code Security Reviewer Action?**

Yes. The documentation for `anthropics/claude-code-security-review` uses "GraphQL Security" as its example of a technology-specific custom category, meaning a set of checks for your own tech stack. The example reads:

```
**GraphQL Security:**
- Query depth attacks allowing unbounded recursion
- Field-level authorization bypass
- Introspection data leakage in production
```

It lists three checks: query depth attacks that allow unbounded recursion, bypass of field-level authorization, and leakage of introspection data in production. To use a category like this, put it in a text file and reference that file with the action's `custom-security-scan-instructions` input.